Before approving an agent for deal work, an IT auditor wants a list of which component can read seller files, which can write, and which reaches outside systems.

The `diligence-grid` template in anthropics/claude-for-legal divides these powers across four tiers. `doc-reader` has `Read` and `Grep` plus read connectors to Box, Google Drive and iManage. `extractor` has `Read` and `Grep` and no connectors. These two touch untrusted documents, read-only, and return length-capped, schema-validated JSON.

The `normalizer`/orchestrator has `Read`, `Grep`, `Glob` and `Agent`, with no connectors except an optional read-only Definely connection. It sees only structured data. `grid-writer` has `Read` and `Write` and no connectors; it is the Write-holder and does not touch untrusted documents.

The split exists because data-room files may contain manipulative strings. For the auditor's list, neither worker that reads raw documents holds `Write`.